**I read a lot of preprints, and the arXiv links I've saved are all the `/abs/` kind. My understanding is that the PDF Viewer plugin can take those as they are, without me digging out the PDF link. Is that correct?**

Yes, that's correct. arXiv is one of the supported sources named in the `view-pdf` skill of the PDF Viewer plugin, which lives in the GitHub repository anthropics/knowledge-work-plugins, and arXiv `/abs/` URLs are converted to the PDF automatically. You can give Claude the link you saved, and it opens the paper in the interactive viewer with the `display_pdf` tool. The skill mentions this conversion only for arXiv. For other sites, such as bioRxiv, Zenodo or OSF, it says to use the direct PDF link and not the landing page.